**`claude ultrareview` and workspace trust**

The `claude ultrareview` command began requiring workspace trust in Claude Code 2.1.309 (October 22, 2026). On a terminal, the command asks for trust. Without a terminal to ask on, it refuses to run. Scripts were given two ways through: pass `--trust-workspace`, or set `CLAUDE_CODE_DISABLE_ULTRAREVIEW_TRUST_CHECK=1`. The flag takes no value, so a PR number or base branch has to come before it.

```bash
claude ultrareview 123 --trust-workspace
```